# Decision guide: answering Claude Code's auto mode classifier charge notice

In Claude Code's auto mode, a classifier checks actions before they run. The classifier charge notice, which ends with "this session isn't eligible", appears when the server's checks aren't reaching the session. At the prompt, Claude Code pauses the action it was about to check and waits for an answer.

**If you want the work to go ahead,** press **Enter**. Claude Code sends its own classifier requests for the paused action and for the remainder of the session. They are billed as token usage as before, unless the API has stopped accepting them. You won't see the notice again in that session. If the notice named an LLM gateway, your acknowledgment also keeps it from reappearing on this machine for 24 hours.

**If you don't want the paused action to run,** press **Esc** or **Ctrl+C**. The action is canceled and the current turn stops. Canceling doesn't change the permission mode: the session remains in auto mode, and the notice comes back before the next action that needs a check.

**If you want to leave auto mode,** answer the notice first, then switch permission modes with `Shift+Tab`.

**If you're also being asked to approve actions behind a gateway,** Enter is not the fix. Acknowledging the charge notice doesn't stop those approval prompts. Claude Code may offer to move you to accept edits mode, and before you agree, be aware that accept edits mode has no safety check.